**Q: I've created a release in Sentry. I assume I now POST my commits to the release's `commits/` path?**

That won't work, because the path has no POST. The sentry-api skill's reference in Anthropic's claude-tag-plugins repository lists `/api/0/organizations/{org}/releases/{version}/commits/` as GET only; it reads the commits in a release. To attach commits, use the `commits` or `refs` arrays on the body that creates or updates the release.

A release is created with `POST /api/0/organizations/{org}/releases/` and a body of this shape:

```
{"version","projects":["slug"],"refs":[{"repository","commit","previousCommit"}],"dateReleased"}
```

`projects` holds project slugs, and each item in `refs` has `repository`, `commit` and `previousCommit`. Since your release already exists, send the arrays in a `PUT` to `/api/0/organizations/{org}/releases/{version}/`.